**I'm hardcoding per-token prices in a cost tracker for our Claude API service. I know these numbers well by now. Do I really have to look them up again?**

You do. Anthropic's Pricing page is the authority for per-model Claude API rates and for the price multipliers, such as those applied to cache writes and cache reads. A remembered rate does not count as a source for any model, whether the dollar figure ends up in an estimate or in code. Cache reads are an easy place to go wrong: their price is a fraction of base input that differs by model, so no single value covers them all. Fetch the Pricing page first, note when you fetched it, and cite it beside each figure you take from it.